Long log files that Claude read during debugging end mid-line in a cloud hosting company's transcript export, and the screenshots in those sessions are nowhere to be found. The developer suspects his own parser, but the Compliance API for Claude Enterprise explains both symptoms.

In local session transcripts (users' machines) and remote session transcripts (cloud) alike, each tool input is truncated to 10,000 bytes by default. The same 10,000-byte cut applies to each text entry in a tool result. Larger content, up to about 1 MiB, is available on request, so longer logs can be recovered within that ceiling.

File contents appear only through these tool calls, and only as text. Non-text content is handled differently by family: a local session shows a placeholder in its place, while a remote session omits it entirely.